How much caching saves depends partly on what a cache read, a prompt token served from the cache, costs for the model in use. Anthropic billed every input token of its 478-problem SWE-bench Pro runs at the input price, kept output the same, and compared that with metered Claude Platform cost. For Claude Sonnet 5.5 at the `high` effort level, the ratio was 2.8 with reads at the $0.20 USD per million launch price and 3.1 at $0.10 USD. At `medium` effort and $0.10 USD it was 2.4. These ratios measure the value of prompt caching.